**Q: I assumed the rate limit usage in Claude Code's status line JSON was a 0–1 fraction and the reset time was in milliseconds. Is that right?**

Neither is correct. The `five_hour` (rolling) and `seven_day` (weekly) windows inside `rate_limits` each supply two values:

- `used_percentage` runs from 0 to 100, so you can round it and append `%` without multiplying.
- `resets_at` gives the moment the window resets as Unix epoch seconds, not milliseconds.

A Python status line script formats the percentage directly, as in `f"5h: {five_h:.0f}%"`, where `five_h` holds the five-hour window's `used_percentage`. Guard against missing values first: `rate_limits` exists only for claude.ai Pro, Max, and Ultra subscribers or behind a Claude apps gateway with spend limits, and only once the first API response has arrived.